Calls that Claude makes to other tools during a long test run get ordinary handling on the Claude Messages API: the application runs them and returns their results in the usual way. The test outcome has its own timing. It is added to whichever message the application sends next after the tests are done. This interleaving is part of async tools, where the slow call was first answered with a `tool_result` block carrying `status: "running"`.